A research team's administrator added one more model to the list of permitted models in his lower-ranked Claude Code policy. His extra permission rules took effect after the company began combining its policies, but the model never showed up.

Under `managedSourcesBehavior: "merge"` (a managed setting, Claude Code v2.1.242 or later), ordinary lists such as `permissions.allow` combine across sources, but restriction allowlists do not. Claude Code takes each of these whole from the highest source that sets it, without adding entries from lower sources. The complete set is `availableModels`, `allowedMcpServers`, `allowedProviders`, `strictKnownMarketplaces`, `allowedChannelPlugins` and the `fallbackModel` chain.

His model has to be added to `availableModels` in the highest source that sets that key. One key carries an extra condition: for `allowedProviders`, which limits the API providers a machine may use, the machine's own list still limits the result after this rule is applied.